**Q: If I set `settingSources: []` in the TypeScript Agent SDK, my agent runs with no outside settings whatsoever, correct?**

Not quite. `settingSources` controls which filesystem settings load. Left unset, it follows the CLI defaults, which load all sources. An empty array turns off user, project, and local settings:

```typescript
import { query } from "@anthropic-ai/claude-agent-sdk";

const result = query({
  prompt: "Analyze this code",
  options: { settingSources: [] },
});
```

Managed settings are a separate matter. Endpoint-managed policy loads regardless of what you pass. Server-managed settings are fetched when the session authenticates with an organization credential on an eligible configuration. Your agent can therefore still be subject to either kind even when the array is empty.